# What varies and what stays fixed across the thread helpers

Seven Claude SDKs include a helper for message threads, the beta Messages API feature that stores a conversation for a short time so later requests stay small. Behavior is common to Python, TypeScript, C#, Go, Java, PHP and Ruby, and so is the extended toolset: `append`, `update`, `fork`, `params`, streamed turns, structured output and a tool runner on the thread. The Rust SDK has the `thread` parameter without a helper. The differences lie in three places.

The first is construction. Go passes a typed struct, `client.Beta.Messages.NewThread(anthropic.BetaMessageThreadCreateParams{...})`, and Java uses a builder, `client.beta().messages().thread(ThreadCreateParams.builder()...build())`. C# reaches the helper through an extension method in `Anthropic.Helpers.Beta`, `client.Beta.Messages.Thread(new ThreadCreateParams { ..., Messages = [] })`, and insists on `Messages` even when it is empty. PHP writes `$client->beta->messages->thread(...)` and Ruby writes `client.beta.messages.thread(...)`.

The second is the send call. Go takes a context and a second typed struct: `thread.Send(ctx, anthropic.BetaMessageThreadSendParams{...})`. Java accepts a string in `thread.send("...")`, C# awaits `thread.Send(...)`, and PHP passes an array in `$thread->send([...])`. Ruby names the method differently, as `thread.send_message({...})`.

The third is option spelling. The `continue_unthreaded` behavior, which makes the helper carry on without the `thread` field after a `thread_unsupported_request` error, is selected at creation. Python writes `unsupported_request_behavior="continue_unthreaded"`, while TypeScript writes `unsupportedRequestBehavior: "continue_unthreaded"`.

Minimum releases are Python 2.2.0, TypeScript 1.2.0, Go v2.2.0, Java 3.2.0, C# 13.2.0, PHP 1.2.0 and Ruby 2.2.0.